The AWS gateway marks the boundary of what AWS CloudTrail can see on Claude Platform on AWS. All requests that go through the gateway can be captured. Claude Console requests that reach Anthropic directly can't be. You configure CloudTrail within your own AWS account, and enabling it gives AWS and Anthropic no access to your content beyond what is necessary for billing and service operation.